A public library's phone assistant looks up whether a book is on the shelf. After upgrading from Claude Sonnet 4.6 to Claude Sonnet 5, the developer expected more catalog lookups, but callers sometimes get an answer with no lookup at all. The requests turn reasoning off:

```text
thinking: {type: "disabled"}
```

By default, Claude Sonnet 5 is more agentic than Claude Sonnet 4.6: it reaches for tools and runs self-verification loops more readily. Disabled thinking is the exception. In that mode Claude Sonnet 5 is less likely to use tools or to consider searching. Any workload that relies on tool calls with thinking off should add an explicit nudge to the system prompt, for example:

```text
Availability changes all day. Check the catalog tool before answering any question about a book's status.
```